**Turning off background tasks in Claude Code**

A user who wants Claude Code to run nothing as a background task has one switch for the whole feature. It covers auto-backgrounding, the Ctrl+B shortcut and every other part of background task functionality. Version 2.1.4 of Claude Code introduced this switch on January 11, 2026, in the form of an environment variable called `CLAUDE_CODE_DISABLE_BACKGROUND_TASKS`.

```
CLAUDE_CODE_DISABLE_BACKGROUND_TASKS
```